Following a reorganization, an elevator-maintenance firm renamed its GitHub organization from `acme` to `acme-field`. A sister team then claimed `acme` and connected it. The weekly sync still sends `["acme/*"]`.

That request can succeed with the wrong result. In the Claude Tag API (beta, Claude Enterprise organizations only), a Bundle gives Claude repository access in Slack channels or workspaces. A renamed organization's old `owner/*` entry usually returns `repository_not_available`. Once another connected GitHub organization has taken the name, and the firm is allowed to add it, Update Bundle Repositories accepts the entry. Claude gains the sister team's repositories, and `acme-field`, being left out, is removed.

Single repositories carry a similar risk: if one was deleted or transferred and another repository took its name, the old entry grants the newcomer. The sync should read the Bundle's lists first, since reads show current GitHub names.